Suppose an owner keeps the books in QuickBooks, takes payments through PayPal, tracks deals in HubSpot and wants a summary in Slack each week. They can ask Claude for a Monday morning brief covering the QuickBooks cash position, incoming PayPal settlements, HubSpot pipeline movement and the week's calendar, and ask it to name the three things needing attention today. When the Claude for Small Business plugin is installed and set up, a prompt like that starts its /monday-brief skill.